A data engineer is writing an onboarding note for new teammates. The team plans to let an AI assistant work with its Amazon Web Services (AWS) resources, and she wants the note to list, by exact name, what the assistant will be able to call.

For the AWS API MCP Server, the list is short. Its entry in the Claude marketplace on claude.com shows two tools, meaning named functions that the server offers to an assistant:

- `suggest_aws_commands`
- `call_aws`

She copies both identifiers exactly as written, in lowercase with underscores. Her note also records the purpose of the server that provides them: the AWS API MCP Server lets AI assistants manage AWS resources using AWS CLI commands, the command-line instructions for AWS. A teammate who later sees `call_aws` or `suggest_aws_commands` can match either name to that server.